**Q: My understanding is that I can point the `ai-readiness` skill at just one portfolio company and still get a scan. Is that right, and what does it pull out?**

That is right. When the user provides a single company, the `ai-readiness` skill in Anthropic's anthropics/financial-services repository still runs the scan but skips the cross-portfolio ranking.

As for extraction, the skill has Claude pull quarterly updates, board decks and financials for the portfolio or a subset of it. From those materials it records five things for each company: sector, revenue, headcount by function, the tech stack mentioned, and any AI or automation initiatives already in flight.